Evaluating 3,200+ applications from nonprofits took less than an hour for the corporate social responsibility team at Smartsheet, the work management company. No one had anticipated this use. It appeared only days after early access opened for the tool involved, an integration for viewing, creating and managing Smartsheet work inside a Claude conversation, called the Smartsheet MCP Connector.